**Tracing a renamed Claude Code runner pool**

To see what a self-hosted Claude Code runner pool was called before and after a settings update, compare two fields in the Compliance API: `previous_display_name` for the old name and `display_name` for the current one. A missing `previous_display_name` is ambiguous, because the optional field is left out both when the name stayed the same and when the earlier value was unavailable. The pool is identified by `runner_pool_id`. These fields come from the `claude_code_runner_pool_updated` activity, listed by `GET /v1/compliance/activities`.